**How long the Claude API keeps a threaded conversation**

One hour after the last use is the longest that the Claude API retains a conversation created with the Messages API `thread` parameter. Until deletion, the contents exist in memory alone, protected by encryption with a key that the server manages, and nothing reaches durable storage. Even so, the feature doesn't qualify for zero data retention (ZDR), although other ZDR eligible features remain usable as before. These terms cover the message threads beta.